Ask Claude Sonnet 5.5 to add up the amounts in a document and return the total as JSON, and it will often respond straight away, with no thinking ahead of the answer. The same pattern appears on other short multistep jobs with JSON output, including rule application and ranking. How likely it is relates to the Claude API effort level: the tendency is most pronounced at `low` and `medium`.